**Bringing a Project's guidance to a Slack channel**

A team that has written conventions into a claude.ai Project may expect Claude to follow them in Slack, but it won't. A channel can't be linked to a Project, and neither the Project's knowledge nor its instructions are read there. To have Claude apply lasting guidance in the channel, write it into the channel's Claude Tag custom instructions, which channel members can edit from the Configure page unless an admin has restricted editing.